The `endpoint_url` of a Claude API telemetry destination (beta), the base URL of an OpenTelemetry collector, may carry a path prefix such as `/otlp`. It should not end with the per-signal path `/v1/traces`, because the API adds that path itself at delivery time. The appending is skipped only when `traces.endpoint_url` is set.

```json
{
  "endpoint_url": "https://gateway.example.com/otlp",
  "workspaces": {"type": "all"}
}
```

With this body, traces are posted to `https://gateway.example.com/otlp/v1/traces`.